`remote-time-off-workflow` is the leave-related skill in the Remote.com plugin for Claude. It can submit, approve, decline or cancel time-off requests in Remote, and it also checks leave balances and manages public holidays. The skill is meant to be used when a user mentions PTO, vacation, sick days, leave or days off.